After a network timeout, a telecom reseller's automation ran again and repeated its decisions on employees' connector requests in Claude Enterprise. The developer counts 30 calls in the job log but far fewer events in the Activity Feed, the Compliance API's record of who changed what and when.

The gap can be normal. Approving, denying, setting a block and removing a block through the Admin API's Connectors API are recorded in the organization of the key that made the write. The key, an Enterprise Admin API key with the write scope for connector requests, appears as an `api_actor`. Reads leave no activity, and a write that changes nothing leaves none either. The developer should compare the feed with effective changes only, using a key with `read:compliance_activities` or `read:org_audit`. The Connectors API is in beta for Claude Enterprise and unavailable with HIPAA readiness enabled.